# Budget review: three proposals for a totals extractor on Claude Sonnet 5.5

The extractor sends reports to Claude Sonnet 5.5 on the Claude API and gets totals back through structured outputs, the feature that makes the response text JSON matching a schema. It uses no tools. Three proposals came in.

**Proposal A: switch to `thinking: {"type": "between_tools"}` to cut thinking.** Rejected. In a request without tools, this setting has Claude Sonnet 5.5 answer without thinking first, and accuracy on multistep tasks like totaling is lower. With structured outputs the text has no room for working, so the model's thinking is where the sum gets worked out. The setting would also block a planned use of per-message effort (beta): under `between_tools`, a per-message `output_config.effort` that differs from the current level returns a 400 error. Adaptive thinking, which allows thinking before the answer, fits both needs.

**Proposal B: split each job into an answer request and a JSON request.** Rejected on price. In testing, that split produced high answer accuracy and high JSON compliance, with very high cost and latency.

**Proposal C: lower effort to `low` and shrink `max_tokens`.** Returned for changes. Effort controls how much the model thinks, and `low` and `medium` are where Claude Sonnet 5.5 most often skips thinking on these tasks, which can reduce accuracy. Those are also the levels at which, with structured outputs, it occasionally thinks all the way to `max_tokens`, something that almost never occurs at `high` and above. Thinking counts toward `max_tokens`, so the limit needs room for the thinking plus the JSON. Its ceiling is what the team accepts spending on one attempt. A response whose `stop_reason` is `"max_tokens"` is failed and retried, even when its text is valid JSON.